`modelPricing` in a managed policy's `cli` block overrides what a Claude apps gateway (Claude Code v2.1.268 or later) would add from its `pricing` block. An empty value opts that one policy out, and its developers stay at list price:

```yaml
cli:
  modelPricing: {}
```

A policy that instead sets `modelPricing` with its own `multiplier` or `overrides` keeps that setting whole, and the gateway adds no rates of its own to it.